**I'm mainly a frontend developer. Am I right that Anthropic thinks agents would let me take on database work too?**

Yes, that is one of the examples Anthropic gives. Its article on the benefits of agentic coding, where AI agents execute development tasks autonomously, says someone who is primarily a frontend developer can optimize database queries. Two parallel cases appear alongside it: a backend specialist can improve UI performance, and a junior developer can tackle infrastructure automation. The general claim Anthropic draws from these examples is that the barrier to contributing across the full stack drops significantly.